**The `/permissions` command in Claude Code**

`/permissions` opens a dialog where you view and manage Claude Code's tool permissions. It lists every permission rule together with the `settings.json` file that the rule comes from. When auto mode, in which a classifier reviews actions instead of you, is available to the session, the dialog also includes the auto mode classifier rules. Select the **Auto mode** tab to see them.

```
/permissions
```